**Q: I'm about to set `requestedAccessTokenVersion` to `2` on our Entra API app so Claude can connect to our MCP server. What changes in the tokens, and can I just flip it back if something breaks?**

Flipping back isn't that simple. While the MCP server URL stays registered as an Application ID URI, returning to v1.0 tokens requires a tenant administrator's exemption from Microsoft's identifier URI restrictions.

The differences in v2.0 access tokens include these:

- The issuer claim, `iss`, changes and ends in `/v2.0`.
- The audience claim, `aud`, is the API app's Application (client) ID.
- The `upn` claim is absent by default.

Every app that calls this API gets the new tokens, so confirm beforehand that all services validating them, your MCP server included, accept v2.0.